# Doughnut chart and detail table compared in the build-dashboard skill

Anthropic's `build-dashboard` skill, found in the data plugin of the `anthropics/knowledge-work-plugins` GitHub repository, includes patterns for a Chart.js doughnut chart and for a sortable HTML table. Both use the skill's `formatValue(value, format)` function to display numbers, and they differ in input, output and interaction.

| Aspect | Doughnut chart | Sortable table |
|---|---|---|
| Helper | `createDoughnutChart(canvasId, labels, data)` | `renderTable(containerId, data, columns)` |
| Output | A chart with `type: 'doughnut'` and `cutout: '60%'` | A table with class `data-table`, written to the container's `innerHTML` |
| Formatting | `formatValue(context.parsed, 'number')` in the tooltip | `formatValue(row[col.field], col.format)` for columns that have a `format` |
| Interaction | A tooltip with each segment's share | Headers that sort on click |

**Setup.** The chart's look is set inside its helper: `responsive: true`, `maintainAspectRatio: false`, fills from `COLORS.map(c => c + 'CC')`, outlines of `borderColor: '#ffffff'` and `borderWidth: 2`, and a legend at `position: 'right'` with `usePointStyle: true` and `padding: 15`. The table is described by its caller, with each column giving a `field`, a `label` and an optional `format`.

**What the viewer gets from the chart.** The tooltip sums the dataset with `context.dataset.data.reduce((a, b) => a + b, 0)` and computes `((context.parsed / total) * 100).toFixed(1)`. It shows the label, the formatted value and the percentage in parentheses. With values of 600, 300 and 100, a first segment labelled West would read `West: 600 (60.0%)`.

**What the viewer gets from the table.** Header cells carry `cursor:pointer` and call the global `window.sortTable(field)`. A newly clicked column starts in descending order, and further clicks on it alternate between `'asc'` and `'desc'`. The active header is marked ▲ when ascending and ▼ when descending.